**The orchestrator's `/healthz` endpoint**

`/healthz` on the Claude Code self-hosted orchestrator returns `200` on its health port whenever the process is alive. The orchestrator is the optional autoscaling process that starts runners as sessions queue in a self-hosted environment (public beta on Team and Enterprise plans). The body's top-level fields include:

- `connected`: whether the most recent poll succeeded.
- `last_error`: the reason when `connected` is `false`.
- `queue_counts`: spawn request counts by state.

Gate readiness and alerting on `connected` to catch failing polls.